**Q: We'd like Claude to review our PRs automatically, but nobody has time to run a review server or write workflows. I assumed we'd have to host it. True?**

No hosting is involved if you use Code Review. It is an Anthropic-hosted service that reviews pull requests through the Claude GitHub app, and everything runs on Anthropic's infrastructure. Your team has nothing to build and nothing to host. Once it is turned on, Claude posts its findings as inline comments on the relevant lines of the pull request.

Check your plan first: Code Review is available on Team and Enterprise plans. An Owner of your Claude organization is the person who enables it, from the Claude Code admin settings.